**Why an HTTP client must tell its timeouts apart**

One generic timeout handler is unsafe for refreshing customer tokens in Linked billing, part of the Claude Platform OAuth beta. If the request never got to `auth.claude.com`, the refresh token stayed unsent and can be tried later; a connect timeout belongs in this group. If the answer simply didn't come back in time, the server might still be working on the refresh. The token then can't be resent, and the remedy is to stop refreshing that customer and have them link again. That second failure is a read timeout.